"If I remove this block, is the site open again?" Lena, who administers software for a university library, is tidying old rules in Claude Tag and wants to know before she deletes anything.

The removed rule doesn't settle the answer. What she is looking at is a Bundle Domain, an entry through which a Claude Tag Bundle allows or blocks requests in the sessions that can use it. Once a Bundle Domain is deleted, the requests that it allowed or blocked are decided by what else covers them. This applies equally to a deleted block and to a deleted allow, so Lena has to look at what else covers those requests.

To remove the entry, she calls Delete Bundle Domain in the beta Organization API with the Bundle's identifier and the Bundle Domain's identifier:

```
DELETE /v1/organizations/claude_tag/bundles/{bundle_id}/domains/{domain_id}
```